Reads succeed, yet attempts to change something are refused with `403`: this pattern in the Claude Tag API can mean that changes aren't enabled for the organization at all. Such an organization can only read through the API, which is a beta restricted to Claude Enterprise organizations. The Anthropic account team can tell you what the organization is able to change. To confirm the cause, look in `error.details.error_code` for the value `claude_tag_writes_not_enabled`.